**Q: How much coding does Claude Academy's "Introduction to Evals" expect? I can follow Python but rarely write it.**

Being able to read the code is enough for the lessons. The code in "Introduction to Evals" is Python, with one addition: the "Evals in production" lesson includes a GitHub Actions workflow written in YAML. You only need to read that workflow as well. The same lesson has one further assumption, which is that you know pull requests and CI (continuous integration) checks. So your Python reading skill covers most of the course's code, and the thing to confirm before "Evals in production" is that pull requests and CI checks are familiar to you.